**I'm running Claude Code in the Desktop app, and my MCP server is defined in `claude_desktop_config.json`. It's supposed to offer skills, but I never see them when I type `/`. What did I miss?**

The server's origin is the cause. Local sessions you start in the Desktop app support MCP skills in general, but three kinds of servers are excluded there: servers from `claude_desktop_config.json`, Desktop extensions, and claude.ai connectors when used in SSH or WSL sessions.

For servers outside those groups, check the Code tab's Claude Code version. MCP skills need v2.1.331 or later, and skills from claude.ai connectors need v2.1.347 or later.